**What exactly is SEP-2260, and can I build against it as if it were the spec?**

SEP-2260 is a Model Context Protocol (MCP) proposal titled "Require Server requests to be associated with a Client request." The MCP Transports Working Group created it on 2026-02-16, Caitie McCaffrey sponsored it, and it is a Standards Track proposal with Final status.

Building against it alone would be a mistake. A Final SEP is kept as a historical record of the design as it was accepted, so protocol changes made after finalization do not appear in it. Read SEP-2260 to understand the reasoning behind the design, and take your authoritative requirements from the current MCP specification and its changelog.